**Jittered backoff in an eval runner**

Jittered backoff is the retry policy an eval runner should apply to transient Claude API errors such as 429 and 529. The runner, meaning the code that sends each test case to the model and records the result, waits a randomized interval before trying again and stops after a capped number of attempts. The policy keeps passing errors out of the scores. Without retries, those errors appear as spurious failures, and they can make one variant under comparison, or one time of day, look worse than it is.